Narrowing millions of companies and tens of thousands of private equity firms down to the right 300 to 400 potential acquirers typically takes an experienced banker about 10 approaches run simultaneously, each one's results sharpening the others. Reviewing past deal activity is one; searching company websites for current portfolio investments and active acquisition mandates is another. In Anthropic's case study of OffDeal, an AI-native investment bank, this work is called buyer sourcing.